Noor supports several product teams that each have their own workspace in one Anthropic organization. One team says its activity is missing from the shared monitoring dashboard, and she wants to know which workspaces are attached to that monitoring endpoint.

In the Anthropic TypeScript SDK, the endpoint's entry is a telemetry destination, and its nested `workspaces` resource shows the attached workspaces. She passes the destination ID first, then a params object:

```ts
const workspaces = await client.organization.telemetryDestinations.workspaces.list(destinationID, { ...params });
```

Made on the SDK client `client`, the call sends GET /v1/organizations/telemetry_destinations/{destination_id}/workspaces and returns a `TelemetryDestinationWorkspacesPageCursor`. Noor can look through the result for the team's workspace. The `add` and `remove` methods beside `list` take the workspace ID first instead.